**Q: Which env vars send Claude Code to Claude Platform on AWS?**

Three variables switch Claude Code from the default Anthropic API to Claude Platform on AWS:

```bash
export CLAUDE_CODE_USE_ANTHROPIC_AWS=1
export ANTHROPIC_AWS_WORKSPACE_ID=wrkspc_01ABCDEFGHIJKLMN
export AWS_REGION=us-east-1
```

`ANTHROPIC_AWS_WORKSPACE_ID` is required, and Claude Code attaches it to every request as the `anthropic-workspace-id` header. The value `wrkspc_01ABCDEFGHIJKLMN` is only an example, so replace it with the workspace ID from your own Claude Platform on AWS setup. You also need AWS credentials or a workspace API key for authentication. If `CLAUDE_CODE_USE_BEDROCK` or `CLAUDE_CODE_USE_FOUNDRY` is set, unset it, because those providers take precedence in routing.